A database administrator fears one thing above all: an automated helper wiping the live records. Anthropic Deputy CISO Jason Clinton's advice in his CISO's guide to agentic AI is to remove the delete verb from the agent's world entirely, since, he says, it will never attempt an action that isn't in its tool list.

In Claude Enterprise Chat and Claude Cowork, admins can restrict which actions are available within each connector, org-wide and per role, without removing the whole connector. They can allow drafting docs but never automatic sending, or reads and searches but never deletes.

Clinton adds a warning. Claude in Chrome and Claude Code enable more degrees of freedom and are riskier if not governed well. An agent could use an engineer's browser, or their command line CSP (cloud service provider) tool, to delete a production resource.